**Q: My manager says the MCP Financial Services Interest Group has committed to shipping three things: auditability, data lineage and data handling. When are those due?**

Your manager has misread them. The charter of the Financial Services Interest Group (FSIG) in the Model Context Protocol (MCP) community lists three discussion topics: auditability and operational control, data lineage and citation, and data handling. They are illustrative examples of topics relevant to MCP adoption in financial services and are explicitly not predefined deliverables. The list is also not exhaustive, and it will evolve based on community interest. If your team cares about a subject outside those three, anyone can suggest it in the agenda thread that Facilitators open in the `#financial-services-ig` Discord channel before each meeting.